`POST /v1/organizations/federation_issuers/{issuer_id}` updates one federation issuer, the Workload Identity Federation resource (`fdis_...`) that registers an OIDC identity provider with a Claude Platform organization. `GET` on the same Admin API path reads it. Updates carry a restriction for OAuth callers: if the issuer backs a federation rule whose `oauth_scope` is anything other than `workspace:developer` or `workspace:inference`, the caller cannot update it. A rule scoped to `org:admin` is one example of a rule that blocks the update.